Many AI tools for students were regarded by instructors as cheating tools, and Yoonseok Yang, having seen this, wanted to build something that institutions would endorse and educators would love. His goal was an AI Teaching Assistant that backs up human teaching assistants and strengthens critical thinking in students. Instructors at Columbia University, Harvey Mudd and UC Berkeley went on to partner with Pensive, the company Yang co-founded, which builds its assistant with Claude.